# Sample request to an Owner after MCP tunnel setup passes

In Claude Enterprise, engineers deploy the MCP tunnel stack and an Owner (Owner or Primary Owner) acts in claude.ai. With the **Setup token** option, the setup component uses an Owner's token to add its certificate authority (CA) to the tunnel through the tunnel certificate API, which is in beta. Once setup passes, the engineer might send this message.

> Setup has passed on our Kubernetes install, so I need two things from you today.
>
> **1. Revoke the token.** Open the tunnel's page and revoke it under **Setup tokens**. The running install has no further use for it, and until it is revoked or expires, whoever holds it can add or revoke a CA on the tunnel.
>
> I have already removed the copy that we stored in the cluster with `kubectl -n mcp-tunnel delete secret tunnel-setup`. That command deletes the Secret only, and the token stays valid until you act. I left `certificates.setupTokenSecret` in our values, because upgrades and syncs work without the Secret.
>
> **2. Compare fingerprints.** Revoking the token doesn't remove a CA that it added. I am attaching the CA fingerprint that I printed for each install. Please check them against **Certificates** on the tunnel's page. Our forward proxy's CA isn't expected among them.
>
> If you see a CA that neither of us can account for, we will work through "Revoke an unused certificate" together. That procedure begins by ruling out an old CA that one of our installs still serves. If the CA remains unexplained, we also respond to the tunnel as compromised, even if you have revoked that CA by then.

Repeat the revoke, print and compare steps once for every setup token. A tunnel that never had a setup token created for it skips them.